**Questions and answers before running self-hosted Managed Agents**

*Where is it available?*
Claude Managed Agents with self-hosted sandboxes is a beta on three platforms: the Claude API, Claude Platform on AWS, and Claude Models on Google Cloud (Anthropic managed).

*Does Google Cloud differ?*
Yes. There the worker, the process that takes work items from the environment's queue, is one you write, and it talks to the Environments Work endpoints.

*Is zero data retention (ZDR) available?*
Managed Agents in general is not ZDR-eligible. The one exception is self-hosted Managed Agents under Legacy ZDR. A session is a stateful resource, and its transcript is kept until you delete it.

*How do I see what the queue is doing?*
Request the environment's queue statistics. From the CLI, use `ant beta:environments:work stats`. TypeScript, Ruby and Python expose `client.beta.environments.work.stats()`, and C# and Go expose `client.Beta.Environments.Work.Stats()`. A Python example:

```python
import os

import anthropic

client = anthropic.Anthropic()

stats = client.beta.environments.work.stats(os.environ["ANTHROPIC_ENVIRONMENT_ID"])
print(f"depth={stats.depth} pending={stats.pending}")
```

The `work_queue_stats` result holds `depth`, `pending`, `oldest_queued_at` and `workers_polling`.

*How do I end one session?*
Ask its worker to shut it down through `POST /v1/environments/{environment_id}/work/{work_id}/stop`. The CLI form is `ant beta:environments:work stop`. In Python, pass the work item ID as the first argument of `client.beta.environments.work.stop()` and the environment as `environment_id`, then read `state` on the result.